# Code review: an MCP retry handler that trusts its input

This review concerns a Model Context Protocol (MCP) server using Multi Round-Trip Requests (MRTR), specification version 2026-07-28. On a retried `tools/call`, the client sends `InputResponses` (its answers to the server's questions) and echoes `requestState`, an opaque string the server issued earlier. The handler is outlined in pseudocode:

```text
on tools/call retry:
    state   = base64-decode requestState and parse it as JSON
    answers = the InputResponses object, used as received
    open the project named in state
    apply answers and return the result
```

**Blocking: the state is never verified.** Base64-encoded JSON is a permitted format, but encoding gives no protection. `requestState` travels through the client, so a malicious or compromised client could rewrite it to alter server behavior, bypass authorization checks or corrupt server logic. Servers MUST validate request state and MUST regard it as attacker-controlled input.

Here the state picks which project is opened, so it influences resource access. Whenever state influences authorization, resource access or business logic, the server MUST protect its integrity, for example with HMAC or AEAD, and MUST reject any state that fails verification. The single exception, where protection MAY be omitted, is when tampering can cause nothing worse than a failed request. Opening the wrong project is worse than that.

**Recommended: the answers are used unchecked.** The server SHOULD validate that the client's data forms a valid `InputResponses` object and that its contents parse correctly before applying them.

**Keep in mind while adding that check:** do not make it reject unfamiliar parameters. Extra information in `InputResponses` that the server does not recognize or need SHOULD be ignored.